Self-chat, in the Claude Code iMessage plugin, means sending an iMessage to yourself from any device. Such a message reaches the assistant immediately, because self-chat always bypasses the plugin's access control. The first time the assistant sends a reply, macOS shows an **Automation** permission prompt reading "Terminal wants to control Messages", and the user needs to click OK.